**`tool_choice: {"type": "any"}` in the Claude Messages API (beta)**

`BetaToolChoiceAny`, written as `{"type": "any"}` in the `tool_choice` parameter of the beta `POST /v1/messages` endpoint, makes the requested model use any of the available tools. It accepts the optional boolean `disable_parallel_tool_use`, which defaults to `false`. When that field is `true`, the output contains exactly one tool use. The same flag under `"auto"` has a looser meaning of at most one tool use.

```json
{
  "tool_choice": {"type": "any", "disable_parallel_tool_use": true}
}
```